Ravi runs several cooperating research agents from a Ruby service on Claude Managed Agents. He coordinates them with his own glue code, and he cannot easily tell when a session failed because it hit a limit.

The Anthropic Ruby SDK added relevant Managed Agents features over four releases:

- Version 1.77.0 (2026-10-07) added `url_sources` to the `web_fetch` tool config.
- Version 1.78.0 (2026-10-09) added workflows, multiagent configuration and thread status filtering.
- Version 1.79.0 (2026-10-14) added `execution_identity` to agents.
- Version 2.4.0 (2026-11-02) added the session error types `tool_use_limit_reached_error` and `compaction_limit_reached_error`.

Workflows and multiagent configuration address his coordination code, and they require 1.78.0 or later. To recognize tool use and compaction limits, he can check session errors for those two types on 2.4.0 or later, which also includes the three earlier additions.